# Questions and answers: input, writes, UI and evals in anthropics/commerce-agents

These answers describe the reference patterns that `/review-commerce-agent`, a command in the commerce-builder plugin for Claude Code, uses when comparing an existing shopping or merchant agent. "The role" is shopping or merchant.

**What happens to third-party text before the model sees it?**
It is sanitized, fenced and capped, not read as-is. `Fence` in `commerce_common/fencing.py` implements this, under commerce-trust-safety rules 1–4.

**How are remembered facts controlled?**
They are validated against a schema and pass through a single write filter in `commerce_common/memory.py` (rules 12–15 of the same skill).

**Can a write take any id?**
No. Seen ids, caps and a lock are enforced in code instead of being stated in prompt text, and a held call names the gate. The role's `gates.py` and the state model in `types.py` carry this, under rules 5–9 and 16.

**Where does the user's identity come from?**
The principal is bound at session start and state is saved with the session (`examples/demo_common/sessions.py`). That replaces a user id in the request and state rebuilt per request.

**How do UI components reach the frontend?**
Through one tool per component. The server fills it and sends one `ui` event for each, rather than the component being parsed out of text. The commerce-ui-tools skill covers `commerce_common/presentation.py` and the role's `enrichment.py` and `tools/presentation.py`.

**What ties a stated figure to data?**
A prompt rule links every figure, term or order fact to a tool result in the same conversation, and eval cases grade compliance.

**What do those evals look like?**
They use constructed state, a single turn, code graders and a replay gate, in place of whole-conversation cases or having no suite. The commerce-evals skill and `/author-commerce-evals` cover them.